# Comparison: the On-Call Kit's loop and the INC-2047 test fixture

Anthropic's On-Call Kit, published in the repository anthropics/oncall-kit as an unmaintained reference implementation, describes an on-call loop with Claude inside a team's incident channel. An alert fires, Claude investigates and posts a first-pass diagnosis with a link behind every claim, and a human decides what to do. Claude then watches the fix land and records what was learned. The kit's guided setup drafts playbooks from a team's own incident history, including alert threads.

One file in the repository, `test-fixtures/corpus/threads/INC-2047.md`, is an incident thread labeled as a fictional test fixture and dated 2026-06-27. It does not record a real outage. Its story differs from the kit's loop at several points.

| Stage | The kit's loop | Fictional thread INC-2047 |
|---|---|---|
| Trigger | An alert fires. | Sam Wu tells `@ci-oncall` that the docs build is red on main and that no alert fired as far as Sam can see. |
| Investigation | Claude posts a diagnosis with links. | Kai Chen, a person, finds that the case did not match the usual patterns and names the root cause: a markdown lint version broke the docs build. |
| Action | A human decides. | Kai posts the fix, "pinned linter." |
| Follow-through | Claude watches the fix land. | In a message marked `[+22m]`, Kai says metrics are back to baseline and resolves the incident. |
| Lessons | Claude writes down what was learned. | Kai leaves a note for next time that reads "dev report". |

The two start differently, since the loop begins with an alert and the made-up incident begins with a human report to the continuous integration (CI) on-call. Both finish with something written down for the next incident.